# Three Kinds of Tool Call Compared (Claude Managed Agents, Rust SDK, Beta)

The event stream of a Managed Agents session reports tool calls as `AgentToolUse`, `AgentMcpToolUse` or `AgentCustomToolUse`. A custom tool is one that your own program executes. All three events have an optional `evaluated_permission` field of type `BetaManagedAgentsAgentEvaluatedPermission`, and the client's duty depends on both the event and that value.

| Permission | `AgentToolUse`, `AgentMcpToolUse` | `AgentCustomToolUse` |
|---|---|---|
| `Allow` | No action | Run the tool and send `user_custom_tool_result(&call.id, output)`, where `output` is a `String` |
| `Ask` | Send `user_tool_confirmation(&call.id, decision)` | Send the confirmation, and run an allowed call only once the server has echoed it |
| `Deny` | No action | Send nothing, because the server answers the call |
| `None` or another value | No action | Do not execute the call |

For the first two event types a match guard is enough, since `Ask` is the only case that needs a reply. The decision is `BetaManagedAgentsUserToolConfirmationResult::Allow` or `::Deny`. MCP calls add `mcp_server_name`, which lets the approval check see the server as well as the tool:

```rust
// Event = BetaManagedAgentsStreamSessionEvents
// Permission = BetaManagedAgentsAgentEvaluatedPermission
Event::AgentMcpToolUse(call) if call.evaluated_permission == Some(Permission::Ask) => {
    let name = format!("{}/{}", call.mcp_server_name, call.name);
    confirm(&call.id, approve(&name, &call.input)).await?;
}
```

Here `approve` is your function and `confirm` is your helper that sends the confirmation. An `Ask` call waits for that answer, which should come from a person or a rule of your own. Deny when nobody is watching the run, and never allow every paused call.

For the last row of the custom column, the client can leave its loop with `return Err(anthropic::Error::other(problem))`. The session stays open after that return.